`allowedPluginMarketplaces` entries must all be copied into a temporary Claude Desktop profile, the one deployed with `bootstrapEnabled` set to `false` while the bootstrap server (your per-user configuration endpoint) is unavailable. The app uninstalls the plugins of any marketplace that the profile leaves out. Credentials need different handling. If the server sends each user their own inference credential, create a temporary credential for the profile. Leave out other credentials and identifiers that belong to one user, such as a personal token for an MCP server.